An integrations developer needs her agent to call outside services that require tokens. She does not want those tokens sitting where the agent's own code executes.

Claude Managed Agents handles this with vaults, which Anthropic designed to keep credentials out of the sandbox, the place where the agent's code runs. For MCP tools and supported API calls, a proxy outside the sandbox adds the credential to the request. Anthropic describes this mechanism for those two cases, so she should check whether each API call her agent makes is a supported one.

If her company runs self-hosted Managed Agents, announced in private beta on November 12, 2026, it has a further option: it can also store credentials in its own secrets manager. Keeping credentials out of the sandbox is one of the four security principles of Managed Agents.